When an app signs users in with Claude, it sends each user to Claude and then exchanges the returned code for an ID token, a signed token holding the details that the user approved. Building that exchange raises questions about which endpoints to call, how the app authenticates as an OAuth client, and which errors can occur. Claude Platform answers all three in its OAuth endpoints and parameters reference. Signing in with Claude is in beta and might not be suitable for production use.